`POST /sessions/<session_id>/messages` is the endpoint that accepts messages for the research agent from Anthropic's claude-cookbooks repository when it runs in local Docker hybrid mode, the path with a server. The body is JSON with a `prompt` field. This example uses the session ID `demo-1`:

```bash
curl -N -X POST http://localhost:8000/sessions/demo-1/messages \
  -H 'Content-Type: application/json' \
  -d '{"prompt":"What are the latest AI agent trends?"}'
```

A later request that carries the same session ID continues the conversation, and the agent remembers the first turn.